**My Claude Code mod logs before a tool runs, but I need the log line once the tool is done. Do I have to find a different event for that?**

The same `tool.call` hook can do it. In a mod's JavaScript event handler, `next` is the next handler in the chain, and `next(e)` resolves to the result. Await it so the tool runs first, do your work, and then return what you received:

```javascript
on('tool.call', async ($, e, next) => {
  const result = await next(e)
  $.ui.log(e.tool + ' finished')
  return result
})
```

The line appears after each tool finishes. Claude reads the same result it would read without your hook, because the hook gives back exactly what `next(e)` resolved to.